**The `settings` marketplace source in Claude Code**

`settings` is a marketplace source type with the fields `name`, `plugins`, and `owner`. It loads in `extraKnownMarketplaces`, and `claude plugin marketplace add` doesn't produce it. The two administrator policy lists compare it differently. In the `strictKnownMarketplaces` allowlist, it allows an entry that has the same `name` and identical `plugins`. In the `blockedMarketplaces` blocklist, it blocks on the same `name`.